# Decision guide: which Claude Code setting stops which plugins

Plugins reach Claude Code by several routes, and each route has its own switch. Start from where the plugin comes from.

**All plugins synced from a claude.ai account.** Set `"syncClaudeAiPlugins": false` (Claude Code v2.1.273 or later) in user, local or managed settings, or in a file passed with `--settings`. Downloads stop, and plugins already in `~/.claude/plugins/synced/` no longer load. When the key is in user or managed settings, those plugins are also moved to `~/.claude/plugins/.trash/`.

**One synced plugin.** Leave syncing on and set `"<name>@synced": false` in `enabledPlugins`. This works for a synced plugin that your organization doesn't require.

**Plugins from a particular marketplace.** An administrator lists the source in `blockedMarketplaces`, a managed-only key that blocks nothing while unset. Its entries use the same forms as `strictKnownMarketplaces`:

```json
{
  "blockedMarketplaces": [
    { "source": "github", "repo": "untrusted/plugins" }
  ]
}
```

Claude Code consults this list on marketplace add and on plugin install, update, refresh and auto-update.

**Plugins loaded from skills directories.** `@skills-dir` plugins come from `~/.claude/skills/` or a project's `.claude/skills/` directory. Block them by adding `{ "source": "skills-dir" }` to the same `blockedMarketplaces` array.

**Plugins installed by running a command.** The `command` source installs a plugin by running a marketplace-declared command on the user's machine. Set `"disableCommandPluginSources": true` in managed settings (v2.1.229 or later). The command doesn't run, such plugins aren't installed or updated, and installed ones stop loading in terminal sessions. Setting `false` explicitly allows them.

The last three choices require managed settings, which the organization deploys.